**Q: I skipped the Claude Code news around the Opus 4.8 launch. What changed, and why would a Max account be in fast mode?**

Claude Code had three updates on May 28, 2026. The first explains your second question: Max plan users now default to fast mode on Claude Opus 4.8. Fast mode provides faster output token generation.

Workflows also arrived in Claude Code as a research preview. With Workflows, you define multistep agentic plans and run them. The third change was to Auto mode, which was expanded to more users for long-running tasks.